# Rollout checklist: moving a fleet to the September 2026 Claude Desktop releases

Work through these items when updating devices to v1.49585.0 (2026-09-08) through v1.52386.6 (2026-09-13).

- [ ] **Confirm macOS versions.** v1.49585.0 moved the app runtime to Electron 44 (Chromium 152) and made macOS 13 Ventura or later a requirement.

- [ ] **Validate the "Required organization" device policy.** Earlier releases ignored an invalid value. v1.49585.0 changed this so that an invalid value blocks sign-in with a configuration error, which appears in the diagnostic report.

- [ ] **Record the bundled Claude Code CLI.** v1.52386.6 updated it to version 2.1.270.

The remaining items apply to third-party (3P) inference deployments, which use managed configuration.

- [ ] **Read the Setup window.** v1.52386.0 (2026-09-10) added a deprecation notice under any managed-configuration setting that is scheduled to stop being accepted. The notice gives the date and says what to use instead.

- [ ] **Retire the client-certificate fallback.** v1.52386.0 deprecated an undocumented client-certificate fallback setting. Releases from 1.49585.0 on no longer read it, since the app presents TLS client certificates natively. Deployments that still set it kept working unchanged, but two dates were scheduled: an in-app deprecation warning for users from November 3, 2026, and the end of the setting's acceptance on November 17, 2026. Order matters here. Remove the setting once every device is on 1.49585.0 or later.